While upgrading an inherited code-editor plugin to Model Context Protocol (MCP) version 2026-07-28, Hana hears from a teammate that one entry in its capability declaration is being phased out. She needs to know whether it has already disappeared.

The entry is `roots`, an optional field of `ClientCapabilities`, the object describing what an MCP client may support. A client includes it when it supports listing roots, and minimum baseline support is an empty object:

```json
{
  "roots": {}
}
```

As of protocol version 2026-07-28, `roots` is deprecated under SEP-2577. It has not been removed: the capability stays in the specification for at least twelve months, and the deprecated features registry has the details. Hana's plugin can still declare it under 2026-07-28 if it supports listing roots, and she notes the deprecation in the team's maintenance plan.